# `TypeError` when constructing a subagent (Python Agent SDK)

A `TypeError` raised while building a subagent in the Python Agent SDK can come from a snake_case keyword:

```python
from claude_agent_sdk import AgentDefinition

# Raises TypeError
AgentDefinition(description="Reviews code", prompt="Review.", permission_mode="plan")

# Works
AgentDefinition(description="Reviews code", prompt="Review.", permissionMode="plan")
```

Spellings like `permission_mode` and `disallowed_tools` belong to `ClaudeAgentOptions`. The subagent class follows the wire format it shares with the TypeScript SDK, so it expects `permissionMode`, `disallowedTools` and `maxTurns`. Since `AgentDefinition` is a dataclass, the wrong spelling fails as soon as the object is constructed.